"Whose account is 915198916910?" asks the developer of a music school's lesson-booking assistant. The number sits on several denied calls against the AWS KMS key that he set up for Claude, and it isn't one of the school's AWS accounts.

That number is the `userIdentity.accountId` on the expected errors from Anthropic's checks of a customer-managed encryption key (CMEK). On Claude Platform and Claude Enterprise, a check runs when the key is verified, attached to a workspace, or viewed on claude.ai, and each adds four access-denied errors to AWS CloudTrail.

The account ID is one of three values that identify these entries together. He also confirms that `requestParameters.encryptionContext.associatedData` is `Y21lay12YWxpZGF0aW9u` and that `resources.ARN` is the key's ARN, in the form `arn:aws:kms:<REGION>:<AWS_ACCOUNT_ID>:key/<KEY_ID>`. Entries matching all three can be filtered out.